**I'm new to Claude Cowork. If I ask it to record decisions from our threads, where do the records end up? Do I get a separate document every time?**

They accumulate in one running log. Keep a folder named `Decisions/` and give Claude access to it in the Claude desktop app. That becomes your working folder for the thread-to-decision workflow, and Claude adds each new entry to the decision log stored there, for example a file called `decision-log.md`. Monday's pricing decision and Wednesday's vendor decision would therefore both be appended to the same file rather than scattered across separate documents. In Cowork's chat bar the folder appears by name, such as Team / Decisions.